# Design Note: Rolling Out Claude Plugins in an Organization

**Scope.** This note covers how an organization hands out Claude plugins and what belongs in them. A plugin is a group of files that teaches Claude a specific job. It can bundle skills (knowledge and workflows), connectors (links to tools), and sub-agents (specialized helpers).

**Distribution channel.** An individual can add a plugin to a personal account, but organizational distribution takes a different path. Plugins that an organization hands out usually come from a private marketplace, and the organization's admin manages it.

**Install mode.** For a plugin being distributed, the admin has two settings to choose between. One makes the plugin available, so that people install it themselves. The other has it installed by default. A legal team's `/due-diligence` plugin, useful to a small group, is a reasonable candidate for the first setting. A plugin that captures standards everyone is expected to follow is a reasonable candidate for the second.

**What stays out of the plugin.** Skills and connectors do not need a plugin around them. When someone has personal context that applies across all of their work in Claude and is not tied to one plugin, that person can add a skill or a connector on its own. A distributed plugin can therefore concentrate on the shared process, such as standard contract positions and severity classifications, while each person's individual context lives in standalone skills or connectors.